**`disableDeploymentModeChooser` and older Claude Desktop versions**

`disableDeploymentModeChooser` is the key that Claude Desktop versions before v4.16336.0 read in place of the newer `deploymentMode` key; they read only the older one. Setup in v4.16336.0, released 2026-11-03, offered only `deploymentMode`. As a result, a device profile built in that Setup with `deploymentMode` set to `3p` still offers Claude.ai sign-in on the earlier versions. Administrators should therefore also set `disableDeploymentModeChooser` to `true` in the profile until every device has been updated.